Anthropic needs to know where to send Claude Managed Agents notifications and which ones you want, and your server needs a way to verify them. Endpoint registration in the Console covers each need with one field. The destination is a publicly resolvable hostname served over HTTPS on port 443, entered as the URL. The selection is a set of `data.type` values, entered as event types. Verification relies on a 32-byte value prefixed with `whsec_` and displayed only at creation, called the signing secret.